**Q: Any real numbers on how much a do-it-yourself summary shrinks a conversation?**

One measured example comes from the hand-built compaction demo in the Claude Cookbook (published March 20, 2026). Compaction replaces a conversation with a model-written summary. The demo ran it on a short synthetic chat about six model organisms used in aging research, and the conversation shrank from about 741 tokens to about 449 tokens, a 39% reduction. Its printed result:

```
Conversation size: ~741 → ~449 tokens (39% reduction)
```

The summary put the organisms' key facts in a table and kept a section on the core tradeoff between throughput and translational relevance. That 39% describes one small conversation meant to demonstrate the mechanism, so it isn't a general rate for long agent sessions.